S&P Global and LSEG already had their own plugins, and BlackRock was in the process of launching one for its Advisor Center. Anthropic reported this in the README of Claude for Financial Advisors, its plugin of advisor workflows for Claude Cowork, where it explained that some partners provide a plugin of their own as well.